`access_type` is the field on a Claude Platform user profile that describes how an end customer relates to you. `application` is for a customer who uses your product, and it is the default when the field is omitted. `passthrough` is for a company that buys API access from you, for example through your gateway, and it has to be sent explicitly. With the Python SDK:

```python
client = anthropic.Anthropic()

profile = client.user_profiles.create(
    access_type="passthrough",
    external_user_details={"reference_id": "cust-8f2a1c", "country": "US"},
)
```